The Linked platforms page in the Claude Console is where an organization manages linked billing, the beta feature for paying Anthropic directly for Claude usage in third-party apps. The page lists each linked app and shows what each one has cost the organization this month. Monthly spend limits for linked apps are set there, and apps are unlinked there as well.